"Can we put it on the website tomorrow?" asks the owner of a solar panel installation firm, after watching a Claude support chatbot answer warranty questions in a meeting. The developer started that demo with one command:

```bash
streamlit run app.py
```

The demo is not yet in deployable form. Streamlit is a Python framework, and in this setup the chatbot is a set of Python functions called inside a Streamlit app, which is also how the examples in Anthropic's customer support agent guide are built. That arrangement serves as a test deployment. Running Claude as a real-time support chatbot requires an API service.

Two pieces of work get the firm there. The developer first wraps the chatbot code in an HTTP service, for example with Flask or FastAPI. Then comes a user-friendly web interface where homeowners talk to the Claude-powered agent.